**Q: One Claude API key across dev, test and prod is simpler to manage. What would we gain by splitting it up?**

You gain visibility and damage control. Where possible, give development, testing and production each their own Claude API key.

For visibility, separate keys let you correlate your usage with different internal use cases, so you can tell testing traffic from production traffic. For damage control, a compromised key can be disabled quickly while affecting only its own use case. If the development key leaks, for example, you shut off that one key and limit the potential damage, while the production key is left alone.